An administrator who limits the models people can pick in Claude Code has to check whether the restriction reaches each place where sessions run, because a surface enforces what is delivered to it. For terminal (CLI) and IDE use, local sessions in the Desktop app, Agent SDK programs and non-interactive runs, either route works: admin console server-managed settings, or MDM and managed settings files. Web, mobile and cloud sessions and Cowork are where the routes diverge. The setting carried by either route is the `availableModels` allowlist.